A finance analyst named Tomás builds the monthly Claude API spending report for a logistics company. One team's traffic clearly shows up in the token counts, yet his dollar totals contain nothing for it, and he suspects a bug in his script.

That team runs on Priority Tier, which explains the gap. Anthropic's Admin API has two reporting endpoints: the Messages Usage API (`usage_report/messages`) for token consumption and the Cost API (`cost_report`) for financial data in USD. Priority Tier costs use a different billing model and never appear in `cost_report`, so changing the date range will not surface them.

Tomás can still follow how much Priority Tier the team consumes by querying `usage_report/messages` with his Admin API key (`sk-ant-admin...`). That gives him usage only, not costs. His report should state that totals from `cost_report` exclude Priority Tier.